**Members already use our connector. If we rework OAuth to go through our MCP tunnel in Claude Enterprise, who gets disrupted?**

That depends on which of the two methods you choose.

Tunnel OAuth configuration, where a connector setting holds the OAuth URLs, requires a new connector. Reconnecting is certain here: members who were connected have to connect again.

Split metadata, where the OAuth metadata documents list one hostname for browsers and a tunnel hostname for Claude, reaches beyond Claude. The `issuer` changes for each application that validates it, so any other application that checks your authorization server's issuer is affected. Connected members might also need to connect again, so this method doesn't guarantee that existing connections survive.